On Monday morning an esports team's analyst, working from her apartment, finds that she can no longer open the Claude Console. Over the weekend an admin had saved a list containing only the training facility's address. IP allowlisting (beta) applies to the entire Claude organization, so any address left off loses access to the Claude Console and to the covered endpoints, which include the Claude Managed Agents (beta) endpoints for agents, sessions, and vaults.

Two steps, in order, avoid a lockout:

1. Collect the public IPv4 and IPv6 addresses or ranges that traffic leaves from, for every network the organization uses.
2. Have an organization admin add all of them before saving the allowlist.

Home and mobile addresses need care, since they can change without notice. For Managed Agents, the feature works only on the first-party Claude API.